Oksana handles budgets for a software agency. She switched off usage credits in the company's Claude organization and assumed that the developers' trial of a pull request check couldn't cost anything.

That assumption fails for Claude Approvals, the GitHub check that reports who still has to approve. It bills the organization's usage credits for the model runs that a policy starts. Observe mode, the trial setting where the check normally counts as passing, is billed as well. Billing can start, and it continues, while usage credits are turned off.

To keep any policy file from starting billing, an Owner or a Claude Ship admin can turn off Approvals for the whole organization. Where GitHub requires the **Claude Approvals** check, that requirement should be removed before Approvals is turned off.